Synthesize-research, a skill in Anthropic's product-management plugin, gives four pieces of advice on presenting opportunity sizing. Be transparent about assumptions and confidence levels. Show the math behind an estimate. Use ranges rather than false precision: its illustrative example prefers "This affects 1,500-2,500 users monthly" to "This affects 2,137 users monthly". Finally, compare opportunities against each other to create a relative ranking, not just absolute scores.